What happens when code creates an Anthropic SDK client for Claude in Amazon Bedrock (`bedrock-mantle`) with no region argument, on a machine where `AWS_REGION` isn't set? In every SDK but Java, the client next tries the `AWS_DEFAULT_REGION` environment variable. Java is the exception to remember. Its SDK ignores the environment unless the program asks for it, and then it follows the default AWS Region provider chain, whose sources include the AWS config file and EC2 instance metadata. The Java call that asks for this lookup is `BedrockMantleBackend.fromEnv()`.